An agent loop often ends its latest turn with a tool's output, and a question-answering app may end its shared prefix with a file or a picture. Claude API prompt caching can close the cached prefix at any of those spots. A `tool_result`, `document` or `image` block accepts the breakpoint, as do `text` and `tool_use` blocks in messages, tool definitions, and text blocks in the system prompt. In each location the marker is the same field, `"cache_control": {"type": "ephemeral"}`.